# Glossary of Claude Tag network terms

**Claude Tag API.** The beta API, with header `experimental-claude-tag-2026-10-21`, through which a Bundle's domain entries are managed. Only Claude Enterprise organizations can use it.

**Domain entry.** A rule in a Claude Tag Bundle that names hosts and allows or blocks Claude's network requests to them.

**Match object.** The part of an entry that says which requests it covers. Its fields are `hosts`, `ports`, `methods`, `path_patterns`, and `condition`.

**Wildcard host.** A host value that lets an entry match subdomains.

**Path patterns.** Values that confine an entry to some paths of its hosts.

**Agent Proxy.** Claude Tag's network layer. If Claude runs `curl` in a support channel to check `status.example.com`, Agent Proxy handles the request: a matching allow entry lets it pass, and a matching block entry causes a refusal.

**Order of precedence.** The ranking used when more than one entry or credential matches a request. A channel's Bundles outrank its workspace's Bundles, and between matches at the same level a block entry prevails.

**Environment.** The sandbox that Claude works in for a channel. Its network access setting decides a request that no entry or credential matches.

**Unmatched request.** A request that no entry or credential covers. It normally falls to the environment's setting, with one exception: when an entry names the host and allows only some methods (the default) or some paths, Agent Proxy refuses unmatched requests to that host.